**I've got years of old trip proposals sitting in Word files. Can Claude make them reusable in itinovo?**

The itinovo CRM plugin in the Claude marketplace has a skill for this, `offer-to-template`. It turns an offer that the agency sold before into a reusable template in itinovo, the CRM for travel agencies, tour operators and DMCs. The listing gives a quote in Word or PDF and an old programme as examples of such offers. The skill can also start from the programme of a tour operator that the agency works with. In both cases the resulting template is laid out day by day, with its services.